Not every client request in the Model Context Protocol (MCP) can carry a request from the server back to the client under the design accepted from a proposal of 2026-02-03. Only a specified subset of client requests can, which narrowed the scope relative to the spec as it then stood and counted as a breaking change. That restriction comes from SEP-2322, Multi Round-Trip Requests. The authoritative rules today are in the current MCP specification and its changelog.